**Cowork has a "Global instructions" box. Is that text reachable programmatically, or only in the app?**

It is reachable through the Compliance API, at `GET /v1/compliance/organizations/{org_uuid}/user_preferences`. For the current members of one organization, that endpoint reports two saved values: `cowork_global_instructions`, which holds **Global instructions** from Cowork, and `conversation_preferences`, which holds **Instructions for Claude** from claude.ai.

Check three conditions before building on it. The endpoint is in beta. Only Claude Enterprise organizations can use it. And your Compliance Access Key must carry the `read:compliance_user_data` scope. The `read:compliance_org_data` scope does not cover this call, and a key without `read:compliance_user_data` receives 403 Forbidden.